**Same coding standards for every session**

Dozens of Claude Managed Agents sessions need identical coding standards, and each also wants somewhere to write its own notes. Mixing both kinds of content in one writable place would let any session alter the standards. Split them by access rule instead. The standards, along with other conventions or domain knowledge, go in a single memory store that all the sessions attach with `access` set to `read_only`. The notes go in a separate `read_write` store belonging to each session. Memory stores are beta collections of text documents, and one session can attach up to 8.